An IT administrator at a logistics company gets a ticket from a dispatcher. The organization owner turned on sharing last week, yet the dispatcher still has no way to pass her route-summary workflow in Claude to anyone. The company assigns permissions through custom roles.

Her role is the next thing to inspect. Skills are the specialized workflows that members add to Claude, and the organization-level sharing toggle in Organization settings > Skills is not enough by itself when custom roles are in use. The member's role must also have the Share skills with groups capability enabled before the sharing option appears.

The administrator can therefore check two layers: whether at least one sharing toggle is on for the organization, and whether the dispatcher's role includes that capability. Any user who doesn't see the option to share a skill should check with the organization owner.